**Omitting `skills`**

The `skills` option on `query()` in the Claude Agent SDK is optional. When it is left out, every Agent Skill the SDK discovered from the filesystem is enabled, and the Skill tool, which Claude uses to invoke skills, is available. This default matches how the Claude Code CLI behaves. Set the option when you want to control which skills Claude can invoke.